Choosing a worker for self-hosted Claude Managed Agents sessions that attach memory stores rules out several options. A worker started from the `ant` CLI leaves stores unmounted, and five SDK languages have the same limit: C#, Java, PHP, Ruby and Rust. On a self-hosted environment the worker itself has to download and sync each store, and that capability exists in `EnvironmentWorker` from the Python SDK, the TypeScript SDK and the Go SDK.